Luis needs a full export of his school district staff's Claude Academy courses. His file holds only a fraction of the rows he expected. He clicks All time and downloads again, and the file is identical. He is about to copy the table page by page.

That isn't necessary. The CSV download in Claude Academy Org reports includes every row that matches the Learners table's search, course, and status filters, not just the page on screen. A short file points to a filter that is still set, such as a course chosen earlier or text left in the search box. To get every row, Luis clicks "Clear all" first and then downloads.

The 30 days, 90 days, and All time buttons don't change the download. For a date range, he can filter the file afterward on `enrolled_at`, `completed_at`, or `badge_issued_at`, which are in UTC.